**Wait, Snowflake? I saw it named alongside Claude tracing and figured that was a mistake.**

It's no mistake. Snowflake is one of Anthropic's 19 partner destinations for Claude OpenTelemetry traces, where it's described as an agentic control plane with observability and governance built in. OpenTelemetry is the vendor-neutral tracing standard that the Claude API and the Anthropic SDK use to record Messages API requests, tool uses and Managed Agents sessions as spans, each span being one step in a request's trace. Those traces can go to any platform that accepts the OpenTelemetry Protocol (OTLP), and Snowflake is a named example. You can use them to debug failed or slow requests and to track token spend and latency.